GetEnvironment and UpdateEnvironment both act on `/v1/environments/{environment_id}` in Claude Managed Agents (beta). GetEnvironment uses `GET` and returns the environment's details, while UpdateEnvironment uses `POST` and changes it. One level up, at `/v1/environments`, the same two methods give ListEnvironments and CreateEnvironment.

```
POST /v1/environments                    CreateEnvironment
GET  /v1/environments                    ListEnvironments
GET  /v1/environments/{environment_id}   GetEnvironment
POST /v1/environments/{environment_id}   UpdateEnvironment
```